A developer maintaining a restaurant chain's menu-management MCP server re-runs `docker compose run --rm setup`, hoping for a new tunnel token, and the rotation does not happen. He wonders whether to tack an extra flag onto the command line.

This behavior is expected in Docker Compose deployments of MCP tunnels on Claude Platform (research preview) that use programmatic access. The setup binary refuses to rotate when the integer in `--token-version` is unchanged. He has to increment it, for example from `--token-version=1` to `--token-version=2`.

The edit belongs in the `setup` service's command in `docker-compose.yaml`, not on the command line, so that the new value persists for later runs of the setup component. After saving the file, he exports the Workload Identity Federation identifiers and a fresh `ANTHROPIC_IDENTITY_TOKEN`, runs setup again, re-exports `TUNNEL_TOKEN` from `data/tunnel-token`, and runs `docker compose up -d cloudflared`.